Tomasz's trail-planning app sends short questions about park regulations to `claude-haiku-5-5` and long itinerary reviews to `claude-opus-5-6`. He wants hikers to see the regulation sentence behind each answer, and he worries that the two routes will need separate quoting logic.

They won't. The citations feature of the Claude API, which returns the exact passages that support each claim, is available on every model. Its Messages API support is listed as Available for all models. With the Python SDK, one document block with `"citations": {"enabled": True}` serves both routes, and only `model` changes:

```python
client = anthropic.Anthropic()

document = {
    "type": "document",
    "source": {
        "type": "text",
        "media_type": "text/plain",
        "data": "Dogs must be leashed. Campfires are banned above the tree line.",
    },
    "title": "Park Regulations",
    "citations": {"enabled": True},
}

for model in ["claude-haiku-5-5", "claude-opus-5-6"]:
    response = client.messages.create(
        model=model,
        max_tokens=1024,
        messages=[
            {
                "role": "user",
                "content": [
                    document,
                    {"type": "text", "text": "Where are campfires banned?"},
                ],
            }
        ],
    )
    print(response)
```

Tomasz can display the `cited_text` of each returned citation, whichever model answered.